Claude Cowork scheduled task runs that are covered by custom data retention on Enterprise plans follow one of two periods when they are deleted. The organization's chat retention period applies by default. If the organization's retention period for all data is shorter than the chat period, the all-data period is the one used. Anthropic described this rule in its Claude changelog on December 8, 2026, noting that it applies to most scheduled task runs.